Marta runs a two-person illustration studio and keeps receipts in a shoebox and invoices in a spreadsheet. She wants bookkeeping software sized for a business like hers, and she would like it to connect to Claude. One option is SuperBooks, which is listed in the Claude marketplace at claude.com/marketplace/plugins/superbooks under the tagline "Financial OS for small businesses". The listing describes SuperBooks as bookkeeping for freelancers and small teams, which matches a studio of two people. The marketplace page has an "Add to Claude" link, and the SuperBooks connector lets Claude work on her books from her own SuperBooks account.